To advertise that your OAuth authorization server supports workload authorization grants, the beta agent-identity JWTs from Claude Managed Agents, you can publish `urn:ietf:params:oauth:grant-profile:wag` under the optional metadata field `authorization_grant_profiles_supported`. A second value isn't marked optional: `urn:ietf:params:oauth:grant-type:jwt-bearer`, the grant type that Anthropic uses in its token requests, belongs in the list named `grant_types_supported`. Both values go in the authorization server metadata.